**Q: I'm using a 1M model in Claude Code and want auto-compact back at its old point. Is there a command?**

There is. Compacting replaces a conversation with a shorter one, and auto-compact is what Lydia Hallie's August 14, 2026 article "Maximizing the value of your Claude Code sessions" calls a safety net. For people on a 1M model who would rather have that safety net where it used to be, the article gives this command:

```
/autocompact 200k
```

The command needs Claude Code v2.1.221 or later, so check your version before trying it.